**The DHS Program's scope, as stated on the Claude marketplace**

The Demographic and Health Surveys (DHS) Program is the data provider behind the Demographic and Health Surveys listing on the Claude marketplace. According to that listing, the program spans more than 90 countries and 450+ household surveys. The listing describes these surveys as nationally representative and gives their subjects as population, health, and nutrition. The listed MCP (Model Context Protocol) integration lets AI tools query the program's public aggregate-indicator API.